The Key Operating Metrics Dashboard is Chart 7 of Financial Analysis & Performance in the initiating-coverage skill's report template, from Anthropic's anthropics/financial-services repository. It is a multi-panel chart of 3-4 metrics. The template lists customer count or user growth, ARPU (Average Revenue Per User) or ACV (Annual Contract Value), customer cohort retention or net revenue retention, and a unit economic metric such as LTV/CAC (lifetime value to customer acquisition cost) or magic number.